**Keeping a long Claude chat from being reprocessed each turn**

An ongoing conversation with Claude needs its earlier turns as context, but that history doesn't have to be processed again for every follow-up. Prompt caching in the Claude Messages API avoids the repeated work by resuming from a cached prefix. To get this effect with explicit breakpoints, which are markers set on individual content blocks, tag the newest message's last block each time a turn is sent. The tag is `cache_control` with the value `{"type": "ephemeral"}`. Written as a Python SDK message at the end of the `messages` list:

```python
{
    "role": "user",
    "content": [
        {
            "type": "text",
            "text": "Tell me more about Mars.",
            "cache_control": {"type": "ephemeral"},
        }
    ],
}
```